**How sign-in works in the QuickDesign CLI**

The QuickDesign command-line interface (`@quickdesign/cli`) is a community plugin listed in the anthropics/claude-plugins-community repository. It authenticates with a token issued by the QuickDesign web app.

Running `quickdesign login` opens the default browser and waits for the web app to hand a token back. The CLI writes the result to `~/.config/quickdesign/auth.json` with 0600 permissions. That file contains an access token and a refresh token, so when a session expires, later commands refresh it without prompting again.

The browser normally returns the token over a loopback handshake, a connection to localhost on the same machine. A corporate VPN, a container, a remote SSH session or a browser that blocks HTTPS→localhost can prevent that delivery. For these cases the browser tab also shows the access token in a copy box while `login` is running. The user pastes it into the waiting terminal and presses Enter. The two paths run in parallel: the first to finish wins, and the other is cancelled cleanly.

CI can skip the browser by supplying a Supabase JWT (JSON Web Token) in one of three ways:

```bash
QUICKDESIGN_TOKEN=<supabase-jwt> quickdesign spy brands
quickdesign login --token <supabase-jwt>
cat my-token.txt | quickdesign login --token-stdin
```

The `login` command also takes `--timeout <ms>`.

Three more commands manage the session. `quickdesign whoami` reports the active user, the token expiry and a live ping. `quickdesign logout` deletes the stored token. `quickdesign auth config` has the subcommands `show`, `get`, `set` and `path` for inspecting or changing the config file, as in this setting for local development:

```bash
quickdesign auth config set baseUrl http://localhost:3001
```